On a whiteboard, the platform lead of a concert ticketing company has drawn five boxes, one each for Cloud Run, Compute Engine, Cloud Functions, App Engine and GKE. The plan is to register Google with Anthropic five times, once per box, so each service gets its own access to the Claude API.

Workload Identity Federation (WIF) needs only one registration here. A single federation issuer with the URL `https://accounts.google.com` covers all five surfaces, with GKE included when it uses Workload Identity. The separation belongs in federation rules, which match claims in the token. The seat-map assistant and the refund-email drafter each get a rule pinned to their own Google service account's `sub` and `email`, both pointing at the same `issuer_id`. One exception exists: GKE pods that use the cluster's own OIDC issuer with a projected `serviceAccountToken` volume need that cluster-specific issuer instead of `accounts.google.com`.